# Reference: how `detect-breaking-changes` picks its base

The CLAUDE.md file in Anthropic's anthropic-sdk-rust repository describes a CI job called `detect-breaking-changes`. Where CI runs it, the job takes the generated tests from a base and checks them against the contributor's branch. The base depends on how the repository and the branch are set up.

| Situation | Base |
|---|---|
| The repository has a `breaking-change-baseline` tag | That tag |
| The repository has no such tag | `main` |
| The repository also keeps a separate branch for the next release, and the contributor's branch has commits of its own | The commit where the branch left the next-release branch |
| One of the branch's own commits has a `breaking-change-baseline-<name>` tag | That commit |
| There is neither a tag nor `main` | None, and the job skips |

The third row exists so that a break already present on the next-release branch doesn't fail the contributor's job.

A passing result proves little about hand-written code. The job misses most breaks in hand-written API, and it misses every changed default and every newly rejected input. CLAUDE.md leaves it to contributors to call those out.

Finding a break does not mean that a breaking release follows. CLAUDE.md defines such a release as a major version, or a minor one below 1.0, and describes it as rare and a maintainer's call. A behavior change that users could depend on waits for that release or for a deprecation cycle. When a change is small and only technically breaking, the contributor explains its compatibility impact in the PR and does not request a breaking release.